Researchers who want BIDS-formatted datasets, whether MRI, fMRI, EEG, MEG, or PET, can have Anthropic's Claude Science app find and pull them from OpenNeuro; the skill that does this is `openneuro-database`. Those who need the shapes of neurons, meaning morphology reconstructions and morphometrics narrowed by cell type, brain region, or species, get them from NeuroMorpho.Org through `neuromorpho-database`. Claude Science files both Python skills under neuroscience, and they provide access once enabled.